Eight keys, flat strings and a 256-character ceiling are the limits on one of the two ways to give Claude Office add-in users their own config. That mechanism is extension attrs, written per user with `az rest PATCH`, and the eight-key limit applies on Anthropic's app. When the config needs arrays, nested objects or base64, the claude-for-msft-365-install plugin points to the other mechanism, an admin-written HTTPS service able to carry any JSON, known as the bootstrap endpoint.